**Q: Is it right that a new sales hire at Anthropic can get a ready-made set of Claude skills on their first day?**

Yes. According to Anthropic's June 5, 2026 article about Jared Sires, a new hire can install the company's internal Sales plugin for Claude Cowork on day one and have 20-plus skills available. The skills come already wired into the tools the team uses: Salesforce, Intercom, Gong, Google Calendar, Gmail, Google Drive and BigQuery. Before the plugin existed, every new hire spent weeks figuring out their own workflow. Sires, product manager of Anthropic's go-to-market team, assembled it by packaging skills and MCP connectors together.